**We call Claude through `AnthropicFoundryClient`. Are we out of luck on refusal fallbacks?**

You have an option on the client side. Server-side refusal fallbacks are documented only for the Claude API and Claude Models on Google Cloud (Anthropic managed). Elsewhere, the Anthropic C# SDK configures them through the `Handlers` property of the platform's client, using `BetaRefusalFallbackHandler` from the `Anthropic.Helpers` namespace. The handler's `Fallbacks` list names the fallback models for a refused request. The pattern is shown here on `AnthropicClient`:

```csharp
new AnthropicClient
{
    Handlers = [new BetaRefusalFallbackHandler { Fallbacks = [new("claude-opus-4-8")] }]
}
```

Set `Handlers` on your own platform client instead. One exception applies: a `claude-sonnet-5-5` request that sends `between_tools` can't use this handler.